**Giving an external key a readable label**

A readable label such as `prod-us-key` makes an external key config easier for people to recognize than an ID like `ekey_01SDCCSbTxrXDpWc1phhtcfK`. In the Claude API, that label can run from 1 to 255 characters, so an empty string falls below the minimum; null is also an accepted value, and the field can be omitted to leave the label as is. On the Update External Key endpoint, this optional body field is `display_name`.

```json
{
  "display_name": "prod-us-key"
}
```